**`mcp_servers` on `anthropic_beta_agent`**

`mcp_servers` is an optional list argument of the `anthropic_beta_agent` resource in the Anthropic Terraform provider. It names the MCP servers that the Claude Managed Agents agent connects to. Three rules apply. The list holds at most 20 servers. Server names must be unique within the array. Each server must also be referenced by an `mcp_toolset` entry in the resource's `tools` argument, because a server with no such reference is rejected.